Web search, the Claude Platform server tool that Anthropic runs to search the internet and return results with citations, can power production features directly. One example is a fact-check endpoint that verifies every numeric and regulatory claim in a draft against the live web. There is a limit to what such a check proves: a claim being validated on the internet doesn't make it true. Claude's work should always be double-checked.